Sales engineers at Hamid's company demo their product by showing their desktop to prospects, and they have no idea when the picture degrades. Hamid, who builds their Windows meeting client, looks for a reading specific to the shared screen. The Zoom Meeting SDK for Windows provides `GetSharingConnQuality`, which gives screen sharing connection quality for the local user as a `ConnectionQuality` enum value.

```cpp
// Screen share the local user is sending
ConnectionQuality sentQuality = meetingService->GetSharingConnQuality(true);

// Screen share the local user is receiving
ConnectionQuality receivedQuality = meetingService->GetSharingConnQuality(false);
```

A presenter's client passes `true` to check the outgoing share, and a viewer's client passes `false` to check the incoming one. The method requires at least 2 users in the session, with at least one of them sharing their screen. The Zoom plugin in Anthropic's knowledge-work-plugins repository shows these calls in its Meeting SDK for Windows service quality example.